**I'm building a file-fixing loop on the Claude API and I'm not sure when it's over. How do I know Claude is finished editing?**

Check `stop_reason` on each Messages API response. Take a session where `claude-opus-5-6` uses the text editor tool (`str_replace_based_edit_tool`) to fix a syntax error in `primes.py`. Its first response requests a `view` of the file and has `stop_reason: "tool_use"`. After the application returns the contents, the second response requests a `str_replace` edit, again with `"tool_use"`. Each of those needs your code to run the command and send back a `tool_result`.

The last response is different. It contains only text, explaining that a colon was missing at line 19 in `get_primes`, and its `stop_reason` is `"end_turn"`. In this workflow, `"tool_use"` marks pending file work and `"end_turn"` marks the final explanation.